Beta-style responses from the Claude Skills API, with fields like `display_title` and `latest_version`, mean the request is still sending a header that the API no longer needs. Nothing forces a change: such requests keep working, so you can migrate when you choose or stay as you are. Dropping the header is what switches responses to the new shapes. The header in question is `anthropic-beta: skills-2025-10-02`, left over from before the Skills API came out of beta.